An application that used to guarantee a tool call has to give up that guarantee on Claude Sonnet 5.6, where the model may reply without calling the tool and your code must cope. The prompt now explains when the tool applies. Strict tool use, which covers a subset of JSON Schema, is enabled by marking the tool `strict: true` and putting `additionalProperties: false` on each object in the schema, after which you revise its schema keywords and response handling. The Messages API request itself carries `tool_choice: {"type": "auto"}` in place of type `any` or `tool`.